**My Managed Agents event stream died with an error that isn't even an Anthropic API error. Should I crash or reconnect?**

If the stream was already open, reconnect. Some runtimes raise their own error when an open stream times out, so the TypeScript reference loop for Claude Managed Agents (beta) reconnects after any failure while reading the stream.

Errors while connecting are judged more strictly:

```typescript
if (!(error instanceof Anthropic.APIError)) throw error;
const status = error.status ?? 500;
if (status < 500 && ![408, 409, 429].includes(status)) throw error;
```

Only 5xx, 408, 409, 429 or a missing status leads to another attempt, and everything else is thrown. After each attempt, a `finally` block closes the stream with `stream?.controller.abort()`, and the loop waits 1 second before connecting again.